US-only inference from Python code on Claude Platform on AWS takes one keyword argument beyond `model`, `max_tokens` and `messages`. The model has to be Claude 4.6 or later, since anything earlier returns a 400 error, and Claude Opus 5.6 (`claude-opus-5-6`) qualifies:

```python
from anthropic import AnthropicAWS

client = AnthropicAWS()
message = client.messages.create(
    model="claude-opus-5-6",
    max_tokens=1024,
    inference_geo="us",
    messages=[{"role": "user", "content": "Hello!"}],
)
```

The `AnthropicAWS` client takes its region and workspace from `AWS_REGION` and `ANTHROPIC_AWS_WORKSPACE_ID` in the environment. Neither variable pins inference, which here is the job of `inference_geo="us"`.